Ingrid is writing authorization rules in Cedar policy files, and in the same repository she is starting a service that will use Anthropic's Managed Agents. In Claude Code her policy files used to appear as uncolored text, and she was unsure whether any built-in help covered more than the Claude API.

Claude Code 2.1.97 (April 8, 2026) helped on both counts. It added syntax highlighting for Cedar policy files, recognized by the extensions `.cedar` and `.cedarpolicy`, so she names her files with one of those endings. It also updated the `/claude-api` skill to cover Managed Agents alongside the Claude API, a change that the 2.1.98 notes of April 9, 2026 listed again. For her new service, Ingrid invokes `/claude-api` in Claude Code, whether the question concerns the Claude API or Managed Agents.